Before deciding whether his analysts should be able to rate things with thumbs up or thumbs down, Kwame, the Admin of a market-research firm's Claude Console organization, is curious about what happens to those ratings after they reach Anthropic. He would rather read Anthropic's own explanation than guess.

The place to look is Anthropic's Privacy Center. Its article titled "How long do you store my organization's data?" gives more information on how Anthropic collects, uses, and stores feedback data.

After reading it, Kwame can act on his decision in Claude Console. He goes to the Data retention page (platform.claude.com/settings/privacy), finds Usage data and feedback, and toggles the feedback switch on or off, which manages whether members of his organization can submit that feedback to Anthropic.